Sometimes Common Room holds little about a contact: perhaps a name, title, email and tags, with a null `sparkSummary`, the property for Spark's background, influence and persona research. Claude's directions for such a record are to present just the returned fields, name the gaps, and add whatever the web turns up on that name and company, leaving the full profile template unfilled. This is the sparse data rule of contact-research, a skill in the Common Room plugin in anthropics/knowledge-work-plugins.